**SSH connections in Claude Science**

SSH is the second way to connect a server, lab machine, or cluster to Claude Science, set up from the Claude desktop app. It suits cases where a firewall blocks remote control, the recommended HTTPS method, or where you already use SSH. Over SSH, Claude runs shell commands as you, with no sandbox to limit them. Your own computer has to stay awake, with the app open, for as long as Claude is working.